Carlos designed his real-estate listings panel on the assumption that every link opens instantly, since his Connectors Directory listing has an **Allowed link URIs** allowlist of trusted destinations. Then a teammate ran it against a development server, and confirmation prompts appeared everywhere, leaving the panel stuck.

An MCP App has to stay usable when Claude's **Open external link** modal shows up, because an allowlist doesn't remove it in every case. Custom and local connectors can't declare an allowlist, and the app may run outside the directory during development or in self-hosted deployments. Web destinations missing from the allowlist, or added since the last published directory update, show the modal. So do `ui/open-link` requests without user activation, meaning no real gesture such as a click came first. Carlos should build each link flow to handle the extra confirmation step.